Months ago, retired engineer Walter made a quick choice about whether his conversations could be used to make Claude better. He has since had second thoughts and assumes the decision is locked in, so he is considering abandoning his Claude Free account and starting over.

There is no need for that. Anthropic states that users of its consumer products, such as Claude Free, Pro and Max, maintain full control and can adjust their privacy settings at any time. Walter can keep his account and change his privacy settings today, then change them again later if he wishes. One point is worth knowing as he decides: allowing use of chats and coding sessions is one of four cases in which Anthropic may use them to improve its models. The others are conversations flagged for safety review, materials explicitly provided such as thumbs up/down feedback, and other explicit opt-ins to training.